To find which farm cooperatives Anthropic has limited, a developer on a crop-advice app loops over every stored ID and fetches the records one after another. She only cares about the few that are flagged.

The Claude API offers two checks for user profiles, the records created for each end customer. Retrieving with `GET /v1/user_profiles/{id}` suits a single profile. For every profile with an open enforcement action (a restriction or ban from Anthropic), she lists user profiles with two filters together: `enforcement_status[]=restricted` and `enforcement_status[]=banned`.

Her loop needs the right stopping rule. A page can come back empty, or shorter than `limit`, while more results remain. The list is finished only when `next_page` is `null`, so she keeps requesting pages until then. On Claude Platform on AWS, the enforcement fields don't always report actions.